Marcus builds internal tools for a travel agency. His home-made assistant runs one tool per question and stops, so a question that needs an alert lookup and then a forecast gets half an answer.

The client in the Rust version of the Model Context Protocol (MCP) "Build an MCP client" tutorial loops instead. For each query:

1. It sends the query and the server's tool definitions to Claude.
2. Claude decides which tools, if any, to use.
3. It executes every requested tool through the MCP session and validates structured results against their output schemas.
4. It sends the results back, including failures marked `is_error`, together with Claude's own blocks, unchanged.

Steps 2 through 4 repeat until Claude answers without a tool call or the `MAX_TOOL_TURNS` limit is reached. The collected text is then displayed in the terminal.